A build engineer named Hana wrote a script that checks her company's plugin repository and fails only when the HTTP request returns an error status. One day she mistyped the repository name, and the script still passed.

The script calls Validate Plugin Marketplace Repository, `POST /v1/organizations/plugin_marketplaces/validate_repository`, which tests whether a plugin marketplace in a public GitHub repository would synchronize into claude.ai. This endpoint does not refuse a request when the repository is missing, is private, or lacks the requested branch or commit. It reports the problem instead: the response is a validation report in which `valid` is `false`.

Hana's fix is to parse the response body and fail the build when `valid` is `false`, in addition to handling HTTP errors. The endpoint belongs to the Plugins API, which serves Claude Enterprise organizations only and excludes Claude Platform (Claude Console) organizations and those with HIPAA readiness enabled.